# Workflow review: three notes on a Claude for PowerPoint session

An analyst on a Pro plan described this session with Claude for PowerPoint, the add-in offered on Pro, Max, Team, and Enterprise plans:

> I opened an empty deck and had Claude generate the slides, planning to add the company template afterward. For background I attached a file from a website I had never used. Then I typed, "Make it better."

**Note 1: apply the template earlier.** The recommended practice is to start with the template already applied and only then ask Claude to generate content. With the template loaded, Claude builds slides using the layouts, fonts, and colors from the slide master. Generating a draft from a blank deck is supported, but when a company template exists, it belongs at the start.

**Note 2: do not use the unknown file.** Claude for PowerPoint should be used with trusted files only. A file from an external source can hold a prompt injection, which is a hidden instruction meant to manipulate the add-in. Such instructions can lead it to extract data, modify records, or perform destructive actions. A download from an unfamiliar site is an example of a file the analyst has no basis to trust.

**Note 3: say what should change.** "Make it better" identifies neither a location nor a problem. Because Claude can target individual slides or elements, a specific request makes use of that ability. The analyst could select a slide and write "Simplify the text on this slide," or name a range with "Restructure the storyline across slides 4 to 7."